**Troubleshooting: List Slack Workspaces in Claude Tag**

These entries cover the beta Claude API endpoint `GET /v1/organizations/claude_tag/slack_workspaces`.

**A lookup returns an empty `data` array.** When the `slack_workspace_id` query parameter is present, `data` holds only the matching workspace, and it holds nothing if that workspace is not set up. Check also which identifier was sent. The parameter expects Slack's identifier, found at `slack.workspace_id` in the workspace object, and not the object's `id`.

**A workspace in an Enterprise Grid returns 404.** The organization may have connected the Slack Enterprise Grid, but each of its workspaces answers 404 until it is set up.

**The request fails with 503.** Look for `include_inherited=true`. That option makes `settings` show what applies in each workspace after the organization's Slack defaults are counted, and it makes every `sources` member name a level. If one of the settings levels cannot be read, the request fails with 503 and does not resolve values against it.

**Values from the Slack defaults are missing.** With `include_inherited` omitted or `false`, `settings` shows only what the workspace stores.

**Only 20 workspaces come back.** Twenty is the default page size. Set `limit` to a number from 1 to 100, and send each response's `next_page` as the `page` parameter of the next request until `next_page` is null.

**A cursor does not continue the listing.** A `page` cursor is opaque and resumes only a request whose `include_inherited` value matches the original. After changing that parameter, start again without `page`.